**Who's behind the content in the Claude Code webinars? I assume it's generic demo material rather than anything the people building the product really do.**

That assumption is mistaken, according to Anthropic's description of its Claude Code webinar series. Attendees walk through workflows that the Claude Code team actually uses. News about new releases comes from the people who shipped those releases. The series also gives attendees direct answers to their questions. So it offers three things: the Claude Code team's own workflows, release news from the people responsible for each release, and a way for attendees to ask questions and get them answered directly.